**Do I need two lists, one for active tools and one for tools I'm holding back?**

A single `tools` list covers both with the Claude API's mid-conversation tool changes beta (header `inline-tools-2026-09-15` or `mid-conversation-tool-changes-2026-07-01`), on supported models such as Claude Haiku 5.5 but not Claude Sonnet 5. One flag marks the hidden entries. In Python:

```python
tools = [
    {"name": "get_weather", "description": "Get weather",
     "input_schema": {"type": "object", "properties": {"city": {"type": "string"}}}},
    {"name": "get_forecast", "description": "Get 5-day forecast",
     "input_schema": {"type": "object", "properties": {"city": {"type": "string"}}},
     "defer_loading": True},
]
```

Here `get_weather` has just `name`, `description` and `input_schema`, so it is visible. `get_forecast` adds `"defer_loading": True`, which makes it deferred: the request knows about it, but it stays out of the model's context until a `tool_addition` block, sent in a system-role message appended to `messages[]`, surfaces it.